**Bedrock Converse + Resumable Messages?**

*Our backend calls Claude through Converse on bedrock-runtime. Can it resume paused responses?*

Not through Converse. On Amazon Bedrock (bedrock-runtime), the Resumable Messages beta works through InvokeModel only, so those calls would have to move to InvokeModel. Check your region too: the feature isn't available in AWS GovCloud, and that holds for both Bedrock options, Amazon Bedrock and Amazon Bedrock (bedrock-runtime).

Resumable Messages, which lets a paused Claude response continue in a later request, has beta status everywhere it's offered. The other places are the Claude API, Claude Platform on AWS, Microsoft Foundry, and Claude Models on Google Cloud in both its Anthropic managed and Google managed forms.